**Using Cowork from a browser or a phone**

A person who wants to run a task such as a bank reconciliation from the web or from a mobile device, rather than at a desktop, depends on remote sessions. These are what bring Cowork, Claude's workspace, to web and mobile. Before relying on them, the person should confirm that their plan offers remote sessions. The other place to find Cowork is the Claude Desktop app.